**Q: Gateway team says every request needs a routing header on top of my key. How do I make Claude Code send it?**

Use the `ANTHROPIC_CUSTOM_HEADERS` environment variable. Some LLM gateways (proxies between Claude Code and the model provider) route or tag requests by an extra header, such as a tenant identifier or a routing key. The variable takes `Name: Value` pairs, one on each line. This adds a routing header called `X-Org-Route` in Bash or Zsh:

```bash
export ANTHROPIC_CUSTOM_HEADERS="X-Org-Route: prod"
```

The PowerShell equivalent is:

```powershell
$env:ANTHROPIC_CUSTOM_HEADERS = "X-Org-Route: prod"
```

Replace the name and value with the ones your gateway team gave you. The header goes out in addition to your credential, so keep the credential configured as well.